Sometimes one Claude Managed Agents session needs its own direction on how to use a memory store, the public beta feature that keeps text documents across sessions. The store's `name` and `description` belong to the store itself, so session-specific guidance, such as telling the agent to check the store before starting any task, goes on the session's resource entry. The field is `instructions`; it may be omitted, it adds to the store's name and description, and its limit is 4,096 characters.

```python
session = client.beta.sessions.create(
    agent=agent.id,
    environment_id=environment.id,
    resources=[{
        "type": "memory_store",
        "memory_store_id": store.id,
        "instructions": "Check before starting any task.",
    }],
)
```